A team trying to cut Claude API spend needs some way to see whether each change worked. When the usage and cost reports are out of reach and the application keeps no record of token usage, the gap is closed in the application's own code. The change costs nothing in output quality, so it ranks as a free win, and all subsequent cost changes are measured through it. The thing to add is logging of `response.usage`.